A cooking assistant adds a note such as "The oven timer has four minutes left" to every turn. After thirty turns the conversation is full of stale timer notes that cost tokens, so the developer writes code to strip old ones out of the history.

Turn-scoped system messages replace that workaround. They are in beta on the Claude Platform with the `mid-conversation-system-clear-at-2026-08-21` header. Put the note in a mid-conversation `role: "system"` message and set `clear_at` on it:

```json
{
  "role": "system",
  "content": "The oven timer has four minutes left.",
  "clear_at": "next_user_message"
}
```

The message renders for the current turn only. Afterward it remains in the history at no token cost, so the stripping code can go. Reminders sent this way don't pile up, and they invalidate neither the prompt cache nor later thinking blocks.